Epic holds a Friday afternoon meeting with many of its development leads, and it once gave an entire session, four hours, to hands-on experience with AI. Seth Hain, Epic's SVP of R&D, told Anthropic that the leads were asked to sit down and experience it themselves: "You need to have that aha moment." He said the aim went beyond those hours, to establishing a foundation for leadership to keep iterating.